How much is owed, when it is due and whose name is on the bill are the three details a user sees after checking an Indian utility, mobile postpaid or broadband bill in a Claude chat. They come from the bill itself, which is fetched from the billing company. The plugin that does the fetching and displays the result is MyBills AI, listed in the Claude marketplace.